**Q: Could middleware look at a 5xx from the Claude API and substitute something else before my PHP app sees an exception? Any traps?**

It can. In the Anthropic PHP SDK, the `$next` closure that a middleware calls to send the request returns a response for every HTTP status, 4xx and 5xx included. The SDK's typed exceptions are thrown only after the whole middleware chain returns, which leaves you room to inspect the error response or replace it.

The traps involve the body. After reading it, either rewind it or return `$response->withBody(...)` with a new body, because the SDK still has to decode it. Streaming responses are stricter: a streaming body can't be rewound, so your middleware has to pass it through unread.